**While reviewing access I found a self-hosted Managed Agents worker running with `roles/claude.admin` in a Google Cloud project that three teams share. It runs fine. Is there anything to flag?**

Flag two things. First, the role is broader than necessary. On Claude Models on Google Cloud (Anthropic managed), a self-hosted Claude Managed Agents worker needs `roles/claude.user` on the project. `roles/claude.admin` functions too, which explains why nothing broke, but it also carries organization-level access.

Second, dropping to `roles/claude.user` won't isolate the teams, because that role spans all workspaces in the project. If the three teams need separate access, each one should have a project to itself, and a separate project also means a separate Anthropic organization.